**I'm new to Entra admin work and have a consent prompt open for the Claude add-ins. How can I tell it's really Anthropic's app?**

Compare the prompt with the values of the multi-tenant application that Anthropic publishes in Microsoft Entra ID for the Claude Office add-ins:

| Field | Value |
| - | - |
| Display name | Claude for Office |
| Application (client) ID | `c2995f31-11e7-4882-b7a7-ef9def0a0266` |
| Publisher | Anthropic, PBC (verified publisher) |
| Supported account types | Accounts in any organizational directory |

The same single application serves both the admin consent link and Nested App Authentication, the method by which the Office host passes a Microsoft Graph token to the add-in. If consent was already granted, check the resulting enterprise application in your tenant against these same values.